Before a factory tour at a company her fund may buy, an operating partner wants to know what to have ready when she asks Claude for help preparing.

The first step of the `dd-meeting-prep` skill, in the private-equity plugin of Anthropic's anthropics/financial-services repository, tells Claude to ask the user for five things:

- **Meeting type**: management presentation, expert call, customer reference, advisor check-in or site visit.
- **Attendees**: who is coming from the target company or third party.
- **Topic focus**: a full business overview, or a specific workstream (financial, commercial, operational, tech).
- **What is already known**: prior meetings, the CIM (confidential information memorandum) and data room findings.
- **Key concerns**: specific issues to probe.

She would answer "site visit" and "operational", then name the attendees and her concerns. Later steps build on these answers, since the question structure depends on the meeting type.